Tool inputs from an agent that fixes Sentry errors are derived from production error data, so logs should record which tool was called and omit what was passed to it. A companion rule concerns who chooses where a pull request goes: the repository, base branch and issue link come from the host server's own tools, and tool input is never their origin. Both rules are meant to survive any edit to the Sentry autofix quickstart for Claude Managed Agents, whose CLAUDE.md lists them.